**Which existing agreement rules a company out of EFS on Bedrock?**

*Quick eligibility question. Does any contract with Anthropic make Enterprise Frontier Safeguards on Amazon Bedrock unavailable?*

Yes, a Business Associate Agreement (BAA). When your company has a BAA with Anthropic, Enterprise Frontier Safeguards (EFS) is not currently available for your organization on Amazon Bedrock, where the feature is in beta. Check for one before you plan the setup work with AWS.

Keep this separate from the rule on protected health information (PHI). The Anthropic BAA condition concerns whether your organization can use EFS on Bedrock at all. The PHI rule concerns the traffic: EFS on Bedrock must not be used for traffic that includes PHI, even under a BAA with your cloud provider.